**Is `CMA_SERVER__API_KEY` just my Claude API key under another name? Setting up self-hosted Claude Managed Agents on Kubernetes.**

No. `CMA_SERVER__API_KEY` is a random value that you generate, while your Claude API key goes in as `ANTHROPIC_API_KEY` in a different Secret. The server uses three Secrets in the `cma-server` namespace. With `PG_PASSWORD` holding the database password and `UPSTREAM_KEY` holding the Claude API key:

```bash
ENCRYPTION_KEY=$(openssl rand -base64 32)
kubectl -n cma-server create secret generic cma-server-db --from-env-file=/dev/stdin <<EOF
PGPASSWORD=$PG_PASSWORD
EOF
kubectl -n cma-server create secret generic cma-server-keys --from-env-file=/dev/stdin <<EOF
CMA_SERVER__API_KEY=$(openssl rand -hex 32)
CMA_STORE__CREDENTIALS_ENCRYPTION_KEY=$ENCRYPTION_KEY
EOF
kubectl -n cma-server create secret generic cma-server-upstream --from-env-file=/dev/stdin <<EOF
ANTHROPIC_API_KEY=$UPSTREAM_KEY
EOF
```

The two generated values use different formats: `-hex 32` for the server's API key and `-base64 32` for the encryption key. Keep a copy of the encryption key outside the cluster, since a restored database needs it.